**Agent Skills as an open format**

Agent Skills are an open format. A skill, meaning a folder that contains a `SKILL.md` file, is not tied to the product it was first written for, and the same skill works in any compatible agent. Compatible agents include VS Code with GitHub Copilot, Claude Code and OpenAI Codex. A dice-rolling skill named `roll-dice` that was created and tested in VS Code therefore also works in Claude Code or OpenAI Codex.